**Does the MeetGeek MCP Server come with its own credentials, or do I bring a key? And can I host it myself?**

You bring the key. The MeetGeek MCP Server uses a MeetGeek API key that the user provides. As for hosting, its Claude marketplace listing says the server is designed for self-hosting and secure operation, so running it yourself is the intended setup. The listing presents the server as "a reliable way" to embed MeetGeek's meeting intelligence into three kinds of destinations: enterprise systems, automation pipelines and AI-driven products. That meeting intelligence comes from MeetGeek.ai, an AI-powered assistant that records, transcribes and analyzes meetings.